**`{ "type": "explicit_url", "url": "https://..." }`**

This `jwks` value registers a Workload Identity Federation issuer on Claude Platform with a direct address for its JWKS, the public keys that verify its JWTs:

```json
{ "type": "explicit_url", "url": "https://..." }
```

Use it in place of `discovery` when the identity provider serves no discovery document, or when discovery is internal-only but the JWKS is publicly reachable. Anthropic never connects to `issuer_url` in this mode. That value is only compared, as a string, with the `iss` claim of each JWT.